# Alert routing runbook for dynamic workflow errors

An on-call rotation that supports Claude Managed Agents (beta, `managed-agents-2026-04-01`) needs a rule for each way a dynamic workflow run can fail. A run is a unit of many-piece work that the agent starts and that spawns its own threads.

**No alert: the run stalls at 64 working threads.** Today a run has at most 64 threads working at once. On reaching that number it holds off creating more until one finishes, and it stays alive. Avoid hard-coding 64 in a monitor, because the API doesn't promise it.

**Route to the agent's owner: `thread_limit_error`.** Found in `result.error.type`. The run exceeded the server's limit on threads over its life and has ended. The stated figure is 1,000, yet the observed count might be higher.

**Route to whoever manages pauses: `timeout_error`.** Also in `result.error.type`. The run outlived its lifetime, which defaults to 24 hours. Check whether it sat paused, as a pause might not stop the lifetime from passing. Check too whether the agent picked a shorter lifetime; client code has no way to set one.

**Route to the session's owner: `max_workflow_runs_error`.** This one arrives as `error.type` on a `workflow_run.error` whose `workflow_run_id` is `null`. The session already had 10 open runs (the default maximum, idle ones included), so nothing was created and the agent's tool call received an error. Past runs are irrelevant: a session may start any number over its life.

**Route to the agent's owner: `unknown_error` or `program_error`.** Each ends a started run, after a `workflow_run.error`. The first means one of the server's other, unlisted limits was exceeded. The second means the workflow broke a rule that is not a limit.

Deduplicate on more than the run id, because a workflow that the server refuses at the start produces a `workflow_run.error` and no run.